**Q: How do I get ESLint to run after each file edit in Claude Code, without asking every time?**

Write a hook. A hook runs something when Claude Code reaches a lifecycle event, and it is the extension for automation that must run on every matching event. Running ESLint after every file edit is a typical use. A hook isn't limited to scripts: it can run your script, an HTTP request, an MCP tool call, a prompt, or a subagent. Wanting something to happen every time without asking is the trigger for writing one.